Every notification that a language-tutoring app receives from Claude Managed Agents falls into the handler's default branch. The developer compares the top-level `type` of the payload with `session.status_idled`, and the two never match.

A Managed Agents webhook payload has two fields named `type`. The top-level one is just `"event"`, which describes the envelope. The specific event kind, such as `session.status_idled` (the agent is awaiting input or is paused at its session budget), sits one level down in `data.type`. The handler has to switch on that nested field.

In the Python SDK, `client.beta.webhooks.unwrap()` verifies the signature and returns the parsed event. Here it runs inside a Flask route, and `notify_user` is the app's own function:

```python
event = client.beta.webhooks.unwrap(
    request.get_data(as_text=True),
    headers=dict(request.headers),
)
data = event.data
match data.type:
    case "session.status_idled":
        session = client.beta.sessions.retrieve(data.session_id)
        notify_user(session)
```